Before-and-after values for an edited telemetry destination appear as a pair of strings, `previous_value` and `current_value`, in the Compliance API activity feed at `GET /v1/compliance/activities`. Each pair belongs to one item of the `updates` array on a `platform_telemetry_destination_updated` activity. The item's `type` tells you which destination field the pair describes, and the possible values are `endpoint_url`, `traces_endpoint_url`, `traces_content_mode`, `workspaces` and `unspecified`.

```json
{
  "type": "traces_content_mode",
  "previous_value": "metadata_only",
  "current_value": "content"
}
```